**When an O365 connector returns calendar data to Claude in Cowork, does that data go past my Inference hooks server, or only what the user typed?**

The tool result is checked too. For a Cowork request that uses an O365 MCP connector in a Claude Enterprise organization, three points are hooked: the incoming prompt, the tool call, and the tool result coming back from the connector. The tool call is hooked only when **Validate tool calls** is on. At each point the flow waits for an allow or deny verdict from your AI security server before it continues.

The last leg is different. Claude's response to the application, such as the finished schedule for tomorrow, is not hooked today, so Inference hooks don't inspect it.